**`chain_coverage.py` and task t13**

`chain_coverage.py` is the script with which Anthropic's `anthropics/single-agent-loop-kit` now checks whether the eval covers the chains of subagent calls found in traces. The kit had no such check on 2026-10-08, and that day's support-desk example run missed one chain: the synthetic production traces include `account` then `returns`, and the eval had no task for it. Task t13 was added for that chain afterwards, along with six more tasks that watch for other breaks.